Check the stop reason first, read the content second: migrated Claude API code follows that order so that a response with `stop_reason: "refusal"` is caught before its content is read. A project may also hold fallback code built on earlier preview shapes, and that code gets updated in the same step. The step is refusal handling, carried out by the `claude-api` Agent Skill under `/claude-api migrate` when a codebase moves to a newer Claude model.